**`"onFailure": "block"` for Code Mode hooks**

`"onFailure": "block"` stops a tool call from code when the `PreToolUse` hook for that call fails. It matters in Code Mode, the experimental Claude Code feature where Claude writes JavaScript that makes tool calls. Use a `command` or `http` hook and add:

```json
"onFailure": "block"
```

The same hook may appear in several settings files. If it does, give it an identical `onFailure` value in each file.